After a cleanup of team permissions, two complaints reach a platform administrator on the same day. A backend developer can no longer steer his laptop's coding session from his phone, and a security engineer can't start fixes for vulnerabilities. The administrator only remembers removing the option to run sessions in the cloud.

That single change explains both. In custom roles on Claude Enterprise plans, the Claude Code cloud sessions capability is the ability to run Claude Code sessions in the cloud. When it is off, members also can't use Claude Code remote control, which controls sessions on their own computer from claude.ai/code or Claude Mobile, and they can't start fixes in Claude Security. To restore both, the administrator grants cloud sessions again in a custom role these members hold, under Organization settings > Roles. The feature must also be enabled at the organization level.